Having to explain the same context again in each new conversation is the problem Anthropic addressed on September 11, 2025. From that date, Team and Enterprise plan users began receiving a Claude app feature that lets Claude retain what they and their teams are working on and how they prefer to work. Anthropic calls this feature memory.